**Planning note: retiring static Claude API keys across a mixed fleet**

Our workloads run on several platforms, and each one will move to Workload Identity Federation, which authenticates to the Claude API with short-lived tokens derived from an identity provider's signed JWT. The inventory records where each JWT can come from.

| Platform | Identity token source |
|---|---|
| AWS | STS web identity tokens, or EKS projected service-account tokens |
| Google Cloud | Google-signed identity tokens from the metadata server |
| Microsoft Entra ID | Managed Identity (IMDS), or Entra Workload ID on AKS |
| GitHub Actions | The Actions OIDC token |
| Self-managed and on-premise Kubernetes | Projected service-account tokens |
| Okta service applications | Client-credentials flow |
| SPIFFE | JWT-SVIDs from SPIRE, Idira Secure Workload Access, or another conformant issuer |

**Cutover sequence, per workload, with no downtime**

1. Configure federation while `ANTHROPIC_API_KEY` stays in place, and confirm that the federation rule (the conditions a JWT must meet) matches the workload's token.
2. Run `ant auth status` in the workload. The API key is still the winner at this point.
3. Unset `ANTHROPIC_API_KEY` wherever it is injected, then rerun the command and confirm that federation wins.
4. With the workload running on its federated token, delete the key on the Claude Console's API keys page, `platform.claude.com/keys/api-keys`.

**Main risk.** The Anthropic SDK ranks `ANTHROPIC_API_KEY` above the federation tiers when it resolves credentials. One copy left in a container environment, a CI secret or a shell profile overrides federation without any notice, and a working API call therefore proves nothing about which credential was used. Owners sign off on step 3 only after checking all three locations.